**Q: I thought zero data retention covered anything sent to `/v1/messages`. Does adding `mcp_servers` change that?**

Yes. A `/v1/messages` request that includes `mcp_servers` uses the MCP connector, Claude's beta feature for connecting to remote Model Context Protocol servers from the Messages API, and the connector is not eligible for zero data retention (ZDR). ZDR arrangements don't cover it. It is not HIPAA eligible either.

Data exchanged with MCP servers is kept under Anthropic's standard data retention policy. That data includes the tool definitions and the results of tool execution.